Working alone, a developer at a self-storage company drafted a launch checklist for a Claude API chatbot. It reads "helpful, polite, saves time." Nothing on it can be counted, and the agents who answer renters' questions every day have not seen it.

Success criteria for a Claude support chatbot should be defined together with the support team, then turned into detailed evaluations with measurable benchmarks and goals. The metrics fall into two sets.

The first set judges how well Claude performs its tasks: query comprehension accuracy, response relevance, response accuracy, citation provision relevance, topic adherence, content generation effectiveness and escalation efficiency. The second judges the business impact of using Claude for support: sentiment maintenance, deflection rate, customer satisfaction score and average handle time.

With the team's input, "helpful" could become response relevance of 90 percent or above, and "saves time" an average handle time lower than human agents achieve.